When team leads rotate at a robotics startup, a script updates their roles in every internal system but one. For the company's Claude Console organization, the script merely posts a chat reminder asking someone to change the admins by hand.

The Admin API on Claude Platform is the place to look. On January 7, 2027, the Admin API gained the ability to manage admins, so the rotation script has a programmatic route where it used to have a reminder.

One limit came with the change: it applied to most Claude Console organizations, which is not all of them. The startup should confirm that its own organization is covered before removing the manual step. The same day also brought a change that, by default, stopped API keys from performing sensitive actions, such as inviting members, in a Claude Console organization, so the script's credential deserves a check too.